Twenty is the ceiling on iterations for a rubric-graded outcome in Claude Managed Agents, and three is what you get without asking. To give the agent more rounds of grading and revision than the default, add the optional `max_iterations` field to the `user.define_outcome` event. The Python SDK example requests the maximum.

```python
client.beta.sessions.events.send(
    session_id=session.id,
    events=[{
        "type": "user.define_outcome",
        "description": "Write a competitor-pricing report as report.md",
        "rubric": {"type": "text", "content": "- No placeholder text, TODOs, or empty sections remain"},
        "max_iterations": 20,
    }],
)
```